Picking a model for a test of token spend by level starts with checking its ID. The Mythos options are claude-mythos-preview, claude-mythos-5, claude-mythos-5-1 and claude-mythos-5-2. Fable has claude-fable-5, claude-fable-5-1 and claude-fable-5-2. Haiku has only claude-haiku-5-5. Sonnet covers claude-sonnet-4-6, claude-sonnet-5, claude-sonnet-5-5 and claude-sonnet-5-6. Opus is the largest group, with claude-opus-4-5-20251101, claude-opus-4-6, claude-opus-4-7, claude-opus-4-8, claude-opus-5, claude-opus-5-5 and claude-opus-5-6. Some of them lack certain levels. Together they are the supported models for comparing Claude effort levels.